Priya maintains a small server that gives Claude.ai access to her company's inventory data. Twice now a technical change has surprised her, and she wants one place where she can follow such changes and also speak up when something breaks.

The GitHub repository anthropics/claude-ai-mcp, titled "Claude.ai MCP Integration", serves this purpose. It is the communication hub for MCP integration in Claude.ai, where MCP stands for Model Context Protocol. The repository has two uses: staying updated on technical changes, and reporting bugs or requesting features.

For Priya, this means two parts of the repository. Its Discussions have an Announcements category that she can subscribe to for notices of changes. Its Issues section is where she files a bug report or a feature request.